One hundred is the largest number of workspaces that a Terraform configuration can list for an Anthropic telemetry destination. Wider coverage comes from two options that also pick up workspaces created later: `all` takes in every workspace, present and future, and `exclude` takes in all of them apart from those it names. For Claude Platform on AWS, each of the two spans every Region. Both are set in the `workspaces` argument of the Anthropic Terraform provider's `anthropic_telemetry_destination` resource.

```terraform
workspaces = { all = {} }
```